A school district's administrator wants Claude Desktop on third-party (3P) to use Brave for lookups and not the inference provider's own engine. He adds the bundled `websearch` server to `managedMcpServers`, then also adds `"WebSearch"` to `disabledBuiltinTools` to make sure the provider's version is gone. Afterward, no search works at all.

The second step caused the problem. Once the built-in web search is configured, Claude Desktop stops offering provider-side search and routes the model's search calls to the built-in server, so nothing more is needed to replace the provider's search.

The `"WebSearch"` entry in `disabledBuiltinTools` is for deployments that want no web search of any kind. It blocks the built-in web search tool as well, so the two settings must not be combined. He should remove that entry and keep the `websearch` server.